**How to answer browser toolset calls by hand**

These steps apply to an application that declares `{"type": "browser_toolset_20260801"}` on the Claude API and executes Claude's browser calls itself.

1. Collect the `tool_use` blocks in Claude's turn that carry `"toolset_name": "browser"`. Expect more than one, because Claude often batches calls.
2. For each block, read `name` to learn which member tool to run, such as `navigate`, `left_click` or `type`. Take the arguments from `input`, which contains only that member's parameters.
3. Execute the calls in the order they appear.
4. Build one `tool_result` for each call, and repeat `"toolset_name": "browser"` on every one.
5. Send the results together in the next `user` message. Leave none out, because the API rejects the next request when a call has no answer.

A failure changes step 3 but leaves the count in step 5 intact. Suppose Claude sends four calls, `navigate`, `left_click`, `type` and `screenshot`, and the click fails. The `navigate` call gets its normal result. The `left_click` result sets `is_error: true` and describes what went wrong. Execution stops at that point, so `type` and `screenshot` never run. Both still get a `tool_result`, each with `is_error: true` and this exact text:

```
Not executed: an earlier action in this turn failed.
```

The `user` message therefore holds four results for four calls: one success, one described error and two skipped actions, all echoing `"toolset_name": "browser"`.